Apex code, org audits, CMS content, data and SOQL queries, architecture diagrams and Experience Cloud sites are six areas of Salesforce work, and six skills match them in that order: sf-apex, sf-audit, sf-cms, sf-data, sf-diagram and sf-experience-cloud. A hook that runs before a tool call, PreToolUse, accompanies them. These six skills and the hook appear on the Claude marketplace listing for the Cirra AI Salesforce Admin plugin.